**Q: What is an "attestation" on the Security posture page, and what does Anthropic keep when I make one?**

A Security posture attestation is a record of how your organization stands on a particular security control. People make attestations on the Security posture page in claude.ai.

For each control, Anthropic stores the latest attestation, and it holds that attestation in two parts. One part is the fields, the structured details such as which control was attested and what value it was given. The other part is the comment, which is the written answer saved alongside it. The split matters because some events and data-handling settings treat the fields and the comment differently.